Lena, a QA engineer, notices a wrong word in the middle of a long Claude Code prompt. Moving one character at a time is slow, and jumping to the start of the line overshoots.

Claude Code's word shortcuts fit this case. `Alt+B` moves the cursor back one word. `Alt+F` moves it forward to the end of the current word. `Alt+D` deletes to the end of the current word and stores the removed text for pasting. If the cursor sits between words, `Alt+F` and `Alt+D` reach the end of the next word instead.

Lena presses `Alt+B` until she lands at the start of the bad word, presses `Alt+D` to remove it, and types the replacement. On macOS all three shortcuts require the terminal to have Option configured as Meta, so a Mac user must turn that on before relying on them.